To place the shared-doc export change within Anthropic's release history, look for the feature label Artifacts and the product label Claude. Those two tags mark the December 2, 2026 update about exporting most Claude Docs shared with other people, including people outside the sharer's organization. The update appears in the changelog on claude.com.